A developer new to Zoom's Real-Time Media Streams, abbreviated RTMS, can choose among three official entry points in the repository list of the partner-built Zoom plugin for Claude, which ships in Anthropic's `knowledge-work-plugins` repository. For a quickstart in Node.js, the repository is `rtms-quickstart-js`. For a hello world from the developer preview, it is `rtms-developer-preview-js`. The official RTMS sample apps are collected in `rtms-samples`.